**Finding pending quotes in itinovo**

A quote in itinovo, the CRM for travel agencies, tour operators and DMCs, can be pending in several ways: it was sent with no reply, it was opened, it carries a change request, it expired, or it remains a draft that was never sent. Locating these quotes and suggesting a next step for each, a follow-up task for example, is what the follow-up-open-quotes skill of the itinovo CRM plugin for Claude does.